**When an async tool loop should stop**

The exit condition for a Claude API loop with async tools is that no call remains running. Claude finishing a reply doesn't meet it, because Claude can report on one job or respond to the user while another slow custom tool is still working. In that state nothing is pending on the `wait` tool. The application waits for output, sends it in a new `user` message as late `tool_result` blocks, and handles the next response, which may call tools or finish again. Stopping at the first `stop_reason` of `end_turn` would leave the result unsent.